**Questions and answers: Zoom Meeting SDK for Web problems recognized by their symptoms**

Some entries in the Zoom plugin's troubleshooting guide (from Anthropic's knowledge-work-plugins repository) list no error number and are identified by what the developer sees.

**Why does the browser report `ZoomMtg is not defined` when I use the CDN?**
The scripts were loaded in the wrong order. Five vendor files come first, each from `https://source.zoom.us/{VERSION}/lib/vendor/`: `react.min.js`, then `react-dom.min.js`, `redux.min.js`, `redux-thunk.min.js` and `lodash.min.js`. The SDK file, `https://source.zoom.us/zoom-meeting-{VERSION}.min.js`, goes last. The order must be followed exactly.

**Why does the SDK hang, or display the wrong language?**
Initialization started before the language finished loading. Request the language, and call `init()` only once `onLoad` fires:

```javascript
ZoomMtg.i18n.load('en-US');
ZoomMtg.i18n.onLoad(() => {
  // ONLY init after language is loaded
  ZoomMtg.init({ ... });
});
```

**Why is the virtual background option grayed out or absent?**
There are three candidates: `SharedArrayBuffer` is not available, the browser is unsupported (the guide lists Safari, iOS and Android), or the hardware is the limit. Rather than guessing, ask the SDK. Its `success` callback receives an object in which `data.result.isSupport` gives the answer, and `data.result.reason` explains a negative one:

```javascript
ZoomMtg.isSupportVirtualBackground({
  success: (data) => {
    if (data.result.isSupport) {
      // VB supported
    } else {
      console.log('VB not supported:', data.result.reason);
    }
  }
});
```